**Q: I review pending spend limit increase requests in the Claude API. I assumed any spend figures attached to them are frozen at the moment the person asked. Is that right?**

No. In the results of `GET /v1/organizations/spend_limit_increase_requests`, the beta List Spend Limit Increase Requests endpoint, a pending request includes a live `spend_summary` for the requester. The `spend_summary` is an object on the request that carries fields such as `amount`, `currency`, `period` and `period_to_date_spend`. The live summary is specified for requests whose status is `"pending"`, so it is the place to look when you want the requester's spend alongside a request that is still awaiting a decision. You can narrow the list to those requests by passing `pending` in the `status[]` query parameter.